The `claude-ai` name was reserved in Claude Code 2.1.282, and version 2.1.283 reverted that reservation. After the revert, skills, commands, workflows and MCP servers' skills and prompts that carry the name load again. Rules written in the following form are ordinary prefix rules:

```
Skill(claude-ai:*)
```